A volunteer treasurer at a community garden uses Claude on the Free plan. She wants help putting together a written report and a short presentation for the annual members' meeting, and she wonders whether the tools for that work are closed to people who don't pay.

Anthropic addressed plan access in its post "Build live dashboards and animate explainers with Claude." According to that announcement, Docs, Slides, and Design were out of beta and on every Claude plan, including Free. Her plan was therefore covered for all three.

The same post gave a different status to two other products. Claude Dashboards and Claude Motion, the post said, were in beta. The statement about availability on every plan, Free among them, named Docs, Slides, and Design specifically.